Before touching any code, an IT administrator at a furniture retailer wants to rule out account problems as the reason Zoom Virtual Agent is not appearing on the company's site. The Virtual Agent 5-Minute Runbook in the Zoom plugin, found in the partner-built folder of Anthropic's GitHub repository anthropics/knowledge-work-plugins, starts in exactly that place. Its first step is called "Credentials and Product Access" and has three checks.

First, the Virtual Agent license must be active. Second, the campaign or entry ID must exist, and it must also be published; existing alone does not pass the check. Third, the API key and the environment must be correct, and the runbook names two environments, `us01` and `eu01`. The administrator confirms all three before moving on to the runbook's second step, which covers browser or WebView readiness.